# How to look up a service account's membership in a workspace with the Claude API

The Claude API endpoint Get Service Account Workspace Member retrieves the membership of one service account in one workspace. Its route is `GET /v1/organizations/workspaces/{workspace_id}/service_accounts/{service_account_id}`.

**Step 1: Get the right credential.** The endpoint requires an OAuth access token that carries the `org:admin` scope. There are two ways to obtain one. You can log in from the command line:

```bash
ant auth login --scope org:admin
```

You can also get the token through a workload identity federation (WIF) rule. An Admin API key is not a substitute, because this endpoint does not accept Admin API keys.

**Step 2: Collect the two IDs.** Both go in the URL path, and both are strings. `workspace_id` is the ID of the workspace that you are asking about, and `service_account_id` is the ID of the service account. The workspace comes first in the path and the service account comes last.

**Step 3: Send the request.**

```bash
curl https://api.anthropic.com/v1/organizations/workspaces/$WORKSPACE_ID/service_accounts/$SERVICE_ACCOUNT_ID \
    -H 'anthropic-version: 2026-10-21' \
    -H "Authorization: Bearer $ANTHROPIC_API_KEY"
```

The `anthropic-version` header takes a string and is optional for this endpoint; the command above sets it to `2026-10-21`. Although the shell variable in the `Authorization` header is called `ANTHROPIC_API_KEY`, the value that it holds must be the `org:admin` OAuth access token from Step 1, sent as a bearer token.